**Is it true Delivery Hero aimed for one in five merged pull requests to come from an AI agent in 2026?**

Yes, that was the stated aim. Rodrigue Schäfer, Vice President of Platform at Delivery Hero, said: "Every fifth pull request that's merged, we want that to be done by Herogen in 2026." Herogen is Delivery Hero's autonomous software delivery agent, and a pull request is a proposed code change submitted for review. Schäfer called the goal "a very ambitious target" and said the company was betting on improvement in LLMs, especially in Claude, to help reach it. At the time of the Claude customer story on Delivery Hero, Herogen accounted for about 9% of all pull requests, with more than 100 merged per day.